A chief information officer has postponed the same rebuild for several budget cycles and asks what an AI-assisted approach would really return beyond saved months. Hyosup Bae, Director and Head of Build Center at LG CNS, answered that question after his team migrated a Korean construction company's 20-year-old project management system with Claude Code. "The ROI is not simply that we did it faster," he said. "The ROI is that we made a previously difficult-to-start project possible." ROI here means return on investment. Anthropic's case study makes the broader claim that, with Claude, LG CNS made a new category of project viable: modernizations that customers had deferred for years because of cost, risk and specialist shortages.